**Q: My wrapper runs `claude -p` and needs to detect an expired claude.ai login. What does that failure look like? I assume it's the same "Please run /login" text?**

It uses different text. In Claude Code's non-interactive mode (`-p`) and in the Agent SDK, a saved claude.ai login that has expired and can't be renewed produces a message that starts like this:

```text
Failed to authenticate: OAuth session expired and could not be refreshed
```

The structured error code is `authentication_failed`. Because that line is only the start of the message, match it as a prefix. Two cautions apply. On Claude Code v2.1.318 or later, a login that hit its time limit says `reached its time limit` instead. Also, revoked or expired OAuth token errors share the `authentication_failed` code.